A process engineer at a chip plant has devised a new etch step that nobody outside the factory would ever see. The IP counsel reviewing it needs to decide who should look at it next.

In `/ip-legal:invention-intake`, from the ip-legal plugin in Anthropic's claude-for-legal repository, this is one of four low-detectability flags (🔴), meaning infringement would be hard to spot:

- a server-side algorithm with no observable output pattern
- an internal manufacturing process, such as a novel etch step in a semiconductor process
- a data-pipeline or analytics methodology that happens inside a competitor's infrastructure
- training data composition or training technique for an ML model, visible only through fine-grained probing, if at all

The skill flags these for the patent-vs-trade-secret decision, where the question is "should we patent it if we could." It routes them to whoever owns trade-secret classification decisions in the practice profile, the plugin's record of the user's practice.